Checking only a JWT's `audience` is not enough to grant Claude API access through Workload Identity Federation. A rule also needs `subject_prefix`, `claims` (exact claim values in a map), or `condition` (a Common Expression Language, or CEL, expression), and it may use several of them together. Adding matchers narrows acceptance, since a single failing one means Anthropic does not accept the token. These settings form the match part of a federation rule.